A business school student is writing about why companies building AI helpers care so much about which model sits underneath. She asks what a company like that actually needs from a model.

Lindy, an AI-powered automation platform, is a useful case. Luiz Scheidegger, Head of Engineering at Lindy, said: "The vision has always been to build an AI employee that provides both maximum capability and maximum ease of use." He added that the aim was to give teams leverage, so they focus on high-impact work while AI handles repetitive tasks. According to Anthropic's case study, Lindy's challenge was finding a model that could power agents able to handle ambiguous tasks, make complex tool calls and communicate naturally, all while maintaining the reliability that enterprise customers demand. Lindy chose Claude, with Claude Sonnet 3.5 as its default model.